**Stored usage data** is the item in the Enterprise Admin Console where an administrator deletes the Claude Desktop usage counts and the Claude Code settings download records that Anthropic holds for the organization. It appears under **Organization settings > Desktop 3P > Telemetry & updates**. The administrator clicks **Delete** next to it and then clicks **Delete usage data**. Anthropic keeps a record of the deletion request itself, and that record contains the organization's ID, the administrator's account ID, and the time.